The `thinking` field of a thinking block is filled by `thinking_delta` events when a Claude Messages API response with thinking is streamed. What text they carry depends on the thinking display setting. Just before the block's `content_block_stop`, a `signature_delta` event delivers the signature that the API uses to verify the block's integrity:

```sse
event: content_block_delta
data: {"type": "content_block_delta", "index": 0, "delta": {"type": "signature_delta", "signature": "EqQBCgIYAhIM1gbcDa9GJwZA2b3hGgxBdjrkzLoky3dl1pkiMOYds..."}}
```